**Do a mod's model calls count toward usage and budgets?**

They do in Claude Code as of version 2.1.325, released November 13, 2026. When a mod calls `$.model.classify` or `$.model.complete`, that call is counted in four places: the cost and token metrics, the `--max-budget-usd` flag, the `$.session.usage()` function, and the `/cost` command.